**New to benchmarking the Claude API. When do I start the stopwatch, and what moments should I log?**

The Claude Cookbook's Python helper `timed_stream()` is a workable pattern. It starts its clock just before sending a streamed request, then records three moments as the reply arrives:

1. The first thinking text.
2. The first answer text, which counts as time to first token (TTFT).
3. The end of the reply, which is time to last token (TTLT).

The thinking and answer marks are each left out if no such text came. Output tokens per second (OTPS) has no stopwatch reading of its own. It is estimated separately by fitting this equation to the recorded runs: TTLT ≈ calls × TTFT + output tokens ÷ OTPS + additional client- or server-side latency.